`enabled: false` is the setting that `web_fetch` and `web_search` should keep on a general-purpose or open-ended Claude Managed Agents agent. In TypeScript it appears in the `configs` array of the `agent_toolset_20260401` entry:

```typescript
configs: [
  { name: "web_fetch", enabled: false },
  { name: "web_search", enabled: false },
],
```

Either value changes to `true` only when the job, as it was described, needs the web. When the tools stay off, the user should be told how to switch them on.